Two maintainers share a Claude Code plugin. One develops with Bun, the other with npm, and both committed their lockfiles. They now disagree about which tool runs on a user's machine when the plugin's packages get installed.

Claude Code settles it by lockfile. When it installs a cached plugin's Node.js dependencies, `bun.lock` selects Bun, while `npm-shrinkwrap.json` or `package-lock.json` selects npm. If a plugin contains more than one, Claude Code takes the first match in this order:

1. `bun.lock`
2. `npm-shrinkwrap.json`
3. `package-lock.json`

With `bun.lock` and `package-lock.json` both present in the plugin root, Bun wins. If the maintainers want npm to run, they need to remove `bun.lock` from the plugin, since Claude Code doesn't try the other lockfile when Bun is missing from the user's PATH.